A graduate student has Claude work through crowded lab plots, using her own Python loop around the Messages API. On a long question a response comes back unfinished, and her code treats it as the final reply. Her workaround is to restart the whole conversation.

She should look at `stop_reason`. The value `pause_turn` means a long turn was paused, and it can be resumed. The manual tool loop in the Claude Cookbook's zoom tool notebook hands the paused content back unchanged as an assistant message and calls the API again, with no new user message:

```python
if response.stop_reason == "pause_turn":
    messages.append({"role": "assistant", "content": response.content})
    continue
```

The `continue` returns to the `client.messages.create` call at the top of the loop. This check comes first, before any tool handling. The manual loop puts no limit on these resumptions, so she should add her own cap for production use.